**Q: If a request doesn't specify an inference geo, what decides it? I was planning to allow only `"us"` on our Claude API Workspace and set the fallback to `"global"`.**

The fallback is `data_residency.default_inference_geo`, which you set through Update Workspace (`POST /v1/organizations/workspaces/{workspace_id}`). It takes `"global"` or `"us"` and is applied whenever a request omits the parameter.

Your planned combination breaks a rule, though. The default has to be one of the values in `allowed_inference_geos`, the Workspace's permitted geos, except when that field is `"unrestricted"`. With an allowed list of `["us"]`, the default can only be `"us"`. A `"global"` default needs `"global"` in the list or an unrestricted setting:

```json
{
  "data_residency": {
    "allowed_inference_geos": "unrestricted",
    "default_inference_geo": "global"
  }
}
```